Swapping in a fresh secret is not enough to update a vault credential managed by the beta Anthropic Terraform provider. The secret arguments are write-only, so Terraform keeps no copy in state or plans and can't detect that the value changed. The API never returns secrets either. To have the rotated value sent, also change the companion argument whose name ends in `_wo_version`. For a secret supplied through `token_wo`, that argument is `token_wo_version`.